During code review at a community radio station, a volunteer spots `==` in the loop that waits for Claude's bulk-written show descriptions. The author says status values in Java are always compared that way.

That habit applies to enums, and this value isn't one. For the Message Batches API, the Java SDK's `processingStatus()` returns a class, so the comparison must use `equals`. The value to wait for is `MessageBatch.ProcessingStatus.ENDED`, which marks a finished batch.

```java
while (!batch.processingStatus().equals(MessageBatch.ProcessingStatus.ENDED)) {
    Thread.sleep(60_000);
    batch = client.messages().batches().retrieve(batch.id());
}
```

Each pass pauses for 60 seconds and then replaces `batch` with a freshly retrieved copy, so the next check sees the current status. Most batches end within 1 hour, but the maximum is 24 hours, and the station's scheduler must allow the loop that long.